**Q: Has Anthropic published anything on how real companies use auto mode in Claude Code? I'd like case studies, not just a feature description.**

Yes. Anthropic's article "Running auto mode in production," written by Molly Vorwerck and dated August 7, 2026, covers three companies: Nuro, Gusto and Garner Health. Auto mode is the Claude Code setting in which a classifier evaluates each action an agent wants to take and blocks the ones that look potentially harmful, instead of asking the user to approve every command. Anthropic spoke with teams at the three companies about how and why they use auto mode as their daily driver to balance speed with safety in their production environments.